After converting Anthropic records to numeric operation codes, a developer at a solar installation company discards the original verb to save a column. Later, an alert meant for altered answers about a security control also fires when someone merely renews one.

The cause lies in how the Compliance API's `org_security_control_attestation_updated` Security posture activity maps to the Open Cybersecurity Schema Framework (OCSF 1.6.0, an open schema for security events). Two `action` values, `changed` and `renewed`, share `activity_id` `3` (Update) and `type_uid` `300403`, so the numbers alone cannot tell them apart. Anthropic's mapping therefore uses `action` twice: to choose `activity_id`, and as an unchanged copy in `unmapped.action`.

```json
{
  "activity_id": 3,
  "type_uid": 300403,
  "unmapped": { "action": "changed" }
}
```

Copy `action` this way on every attestation event, whatever its value. The alert can then match `unmapped.action` equal to `changed` and skip renewals.